To have spans from your Claude API workspaces delivered to your own OpenTelemetry collector, you first register that collector with the organization. Registration is a single HTTP call: send a JSON body describing the collector with the POST method to the organization's telemetry destinations path on `api.anthropic.com`. The resulting record is called a telemetry destination, and the operation is Create a Telemetry Destination. Keep the cap in mind, since enabled and disabled destinations together cannot exceed 10 per organization.

```bash
curl https://api.anthropic.com/v1/organizations/telemetry_destinations \
    -H 'Content-Type: application/json' \
    -H 'anthropic-version: 2026-10-21' \
    -H "Authorization: Bearer $ANTHROPIC_API_KEY" \
    -d '{"endpoint_url": "https://gateway.example.com", "workspaces": {"type": "all"}}'
```